Porting a large library from TypeScript to Ruby was one pre-launch test that Claude Opus 4.6 faced at Shopify, where the port was for an internal prototype. The model reportedly built a shim so it could run against the repo's existing test cases, and then moved almost the entire spec over in one shot, validating against the original test set. The account, published by Anthropic on February 9, 2026, is from Ben Lafferty, a Staff Engineer on the Assistants team.